**`acted_through` on artifact export activities**

`acted_through` is a field of the `claude_artifact_exported` activity returned by the Claude Compliance API activity feed (`GET /v1/compliance/activities`). It says whether Claude itself performed the export. The value `claude_tool` means that Claude made the export, and the activity's `actor` then names either the person Claude acted for or the agent Claude acted as. A null value means that the export came from an artifact's page or from an artifact's code. The field is always present. `unspecified` is also a listed value, and further values may be added over time.